`.claude/skills` is the directory that Claude Managed Agents examines when it discovers skills in a GitHub repository. Two details define the discovery. The location is the repository's root, and the timing is session start, when a run of the agent begins. Keeping skills in this directory lets an agent get them from the codebase as an alternative to uploading.